**I'm new to the security side of our Claude rollout and keep hearing about "inference hooks." How do they actually work, and who decides whether a prompt goes through?**

Your organization's own server decides. With inference hooks, which Anthropic announced in beta on August 5, 2026, you point Claude at your organization's AI security server. After that, each governed prompt is held until the server returns one of two verdicts, allow or deny. The prompt waits for that answer before it reaches Claude. The server makes the decision using the policies your compliance team already has, so the rules come from your organization. The beta is for Enterprise organizations.